**`thinking` blocks in an async tool loop**

A `thinking` block is one of the block types that a Claude response on the Messages API can contain. It has two consequences for a loop that runs async tools, where slow calls get their results later. First, store each response's whole `content` in `messages`, as the reference Python loop does. Second, check what you display: the reference loop prints only `text` blocks, so text that comes back as a `thinking` block isn't shown to the user.